Where to describe a Python script depends on which agent will run it. In the Claude Cookbook's chief of staff tutorial for the Claude Agent SDK (September 12, 2025), scripts live in a reachable folder, `chief_of_staff_agent/scripts`, and each needs a note explaining its purpose and how it is called. Notes for a subagent's scripts belong in the MD file of that subagent, and notes for the main agent's scripts belong in CLAUDE.md. Execution then happens through the Bash tool.